Who to contact depends on which control blocked a claude.ai connector (a remote MCP server on your account) in Claude Code. An Owner is the person to ask for access when the output says `turned off by your organization's connector settings`. An administrator is the one to put the server in the managed configuration when it says `Your organization manages this computer's MCP servers`. Reviewing `allowedMcpServers` and `deniedMcpServers`, or going to your administrator, fits `Your MCP settings or your organization's policy don't allow`. All three messages end a run of `claude mcp add --web`.